`Table` in the `docx` JavaScript library comes with four rules in the resume-generator demo's `docx-js.md` tutorial (anthropics/claude-agent-sdk-demos). Set both a `columnWidths` array and a width on each cell, for compatibility. Apply borders to cells rather than to the table. Set `margins` at table level for consistent cell padding. Give every cell at least one Paragraph. Widths are in DXA, where 1440 is 1 inch.

```javascript
const tableBorder = { style: BorderStyle.SINGLE, size: 1, color: "CCCCCC" };
const cellBorders = { top: tableBorder, bottom: tableBorder, left: tableBorder, right: tableBorder };

new Table({
  columnWidths: [4680, 4680],
  margins: { top: 100, bottom: 100, left: 180, right: 180 },
  rows: [new TableRow({ children: [
    new TableCell({
      borders: cellBorders,
      width: { size: 4680, type: WidthType.DXA },
      children: [new Paragraph({ children: [new TextRun("Regular data")] })]
    }),
    new TableCell({
      borders: cellBorders,
      width: { size: 4680, type: WidthType.DXA },
      children: [new Paragraph({ children: [new TextRun("Regular data")] })]
    })
  ] })]
})
```